**The Pearson/Credly Claude certification program**

The Pearson/Credly program is the paid, proctored route to a Claude certification: Pearson delivers the exams and Credly issues the credential. It is only available to companies in Anthropic's partner program, through the partner training site, anthropic-partners.skilljar.com. Exam scheduling, exam access, vouchers and credentials earned by exam all fall under this program. Claude Academy is separate from it and covers the free completion badges earned through course quizzes.